**Why MCP resources are efficient for context**

MCP resources, the data that a Model Context Protocol server exposes for inclusion in prompts, have one key advantage over tool calls as a way to provide context. Claude receives the document content directly in the prompt. Because the text is already there, the tool calls that would otherwise be needed to access the information are eliminated, which makes interactions faster and more efficient.